**My speedup plan for a Claude API agent covers every technique I could find, but honestly I only care about tool time and I'd rather not touch the model. Am I allowed to prune?**

Yes. Your own interest is reason enough to add a lever to the list or leave one off, so dropping model selection needs no further defense.

Pruning is also good practice. Levers are chosen by workload shape, that is, by where the wait occurs, and most of them won't earn a place on any single workload. A few levers with a reason beside each are more useful than an exhaustive catalog. For slow tools, you might list running independent read-only calls concurrently, caching repeats and adding timeouts, while watching out for tools with side effects or a required order.